Getting code hosted on GitHub scanned for vulnerabilities takes work from both admins and users. On the admin side, the GitHub connector must be switched on under Organization settings > Connectors, and the Claude GitHub App must be installed with access to the target repositories, a step that may wait on approval from a GitHub organization owner. No new app is involved, since Claude Code in the cloud relies on this one too. On the user side, each person links their own GitHub account to Claude. These steps prepare GitHub for Claude Security, a beta Claude Enterprise feature.